**Is there a single function in the bio-research plugin that does the whole cross-technology integration? What goes in and what comes out?**

The scvi-tools skill's sysVI batch-correction reference (anthropics/knowledge-work-plugins) provides one called `integrate_cross_system`. Its input is a dictionary of `{system_name: AnnData}`, one entry per technology, and it returns the integrated AnnData and the trained model. The defaults are `system_key="system"`, `batch_key="batch"`, `cell_type_key="cell_type"`, `n_top_genes=4000` (the number of highly variable genes) and `n_latent=30` (the latent dimensions).

```python
adatas = {
    "10x_v3": sc.read_h5ad("10x_v3_data.h5ad"),
    "Smart-seq2": sc.read_h5ad("smartseq_data.h5ad"),
    "Drop-seq": sc.read_h5ad("dropseq_data.h5ad")
}

adata_integrated, model = integrate_cross_system(adatas)
```